Listing the endpoints that an agent's tools actually need, then blocking outbound traffic to everything else, narrows what an attacker gains from a compromised tool execution. Skip that step and such an execution has a path to arbitrary hosts outside your network. In a self-hosted Claude Managed Agents sandbox (beta), the restriction is enforced through your own VPC and firewall rules, and this developer-owned duty goes by the name network egress controls.